Get Tunnel Certificate (`GET /v1/organizations/tunnels/{tunnel_id}/certificates/{certificate_id}`) is a Claude Admin API endpoint for retrieving one certificate registered on an MCP tunnel, and it has a successor. `/v1/tunnels` on the Claude API supersedes it. New integrations should use `/v1/tunnels` instead, since the Admin API endpoint is deprecated and will be removed after a migration window. Existing integrations continue to work during that window.